**Q: I've run finite-capacity schedulers for years. I assume the date check in Claude for Manufacturing's quote-build skill re-sequences the shop to fit the new job in?**

It does not. The skill states outright that its date check is not finite-capacity scheduling and that a re-optimised shop calendar is out of scope. What it covers is a load check with its reasoning shown, made of three things: the work the job adds, what is already committed on those work centres, and where the job does not fit. In the skill's example of an unachievable but firm date, the question of what gets displaced is flagged to scheduling. The plugin's `daily-production-report` skill holds the same boundary for reschedule proposals, for the same reason.